The `cold-start-interview` skill in Anthropic's `ai-governance-legal` plugin exists to learn how one particular AI governance team works. It sets out to discover four things: the role the company plays in the AI supply chain, which regulations actually apply to it, its red lines for AI use cases, and what a good impact assessment looks like at that company. The answers go into the plugin config, so that every other skill in the plugin reads from the same understanding.